**Q: What is Orshot? I saw the name in the Claude marketplace and have no idea what it does.**

Orshot is an API for automated image, PDF and video generation from templates. The approach is to do the design work once and reuse it. You build a template in the Orshot studio, or have Claude build it through the Orshot connector. After that, you supply new data and Orshot renders on-brand images, PDFs and videos from the same template. A certificate template, for example, is designed a single time and then rendered with a different name for each output. The Orshot connector in the Claude marketplace gives Claude access to this template workflow.